**Is there a cap on how many plugins I can send when updating a Claude Tag Bundle?**

Yes, but it applies only when the request adds something. In the Claude Tag API, which is in beta and available to Claude Enterprise organizations only, a request that adds a plugin to a Bundle can carry up to 200 distinct IDs in `plugin_ids`. Go past 200 and the response is `400` with `plugin_limit_exceeded`.

A Bundle whose list already exceeds 200 isn't stuck. You can send that longer list back exactly as it is, or send a shortened version, and the limit won't block you. An added plugin means one that the Bundle doesn't already hold.